The plain text of a page that Claude fetched sits several levels deep in a Messages API response. From a successful `web_fetch_tool_result` block, the path is `content.content.source.data`. The inner `content` is a `document` with its `title` and `citations` setting, and its `source` is of type `text`. The outer `content`, which also supplies `url` and `retrieved_at`, is the `web_fetch_result` object.

```json
{
  "type": "web_fetch_tool_result",
  "tool_use_id": "srvtoolu_01234567890abcdef",
  "content": {
    "type": "web_fetch_result",
    "url": "https://example.com/article",
    "content": {
      "type": "document",
      "source": {
        "type": "text",
        "media_type": "text/plain",
        "data": "Full text content of the article..."
      },
      "title": "Article Title",
      "citations": { "enabled": true }
    },
    "retrieved_at": "2025-08-25T10:30:00Z"
  }
}
```